Before June 22, 2026, a company using Anthropic's desktop app through AWS, Google Cloud, or Microsoft Foundry could give its staff only two surfaces: Claude Cowork and Claude Code. Anthropic announced on that date that chat now joins them, so all three are available in one app. Anthropic calls this the full Claude Desktop experience for organizations on those clouds.